# Annotated reply to a customer asking for ZDR on a Claude-powered product

A company runs a promptable product on Claude Platform, using Claude models that require data retention. One of its customers, called an end customer in Anthropic's terminology, asks for zero data retention (ZDR). That customer's staff use the product, and it also serves Claude to clients of its own.

> "We can't confirm ZDR today. We're reviewing your eligibility and will write again once setup is complete."

*Note:* Four conditions come before any statement that ZDR applies. Access is on, eligibility is recorded, the customer is marked as eligible, and its traffic has been moved.

> "ZDR is available on certain models and under terms we accept with Anthropic."

*Note:* Only some companies can make this offer, and only on certain models. For a promptable offering, accepting terms is one requirement and checking each end customer's eligibility is another.

> "You asked whether your user profile already qualifies you. It does not."

*Note:* The company must send a user profile ID on requests for end customers it offers ZDR to. It gets there by creating profiles, attributing requests and checking the traffic; on a cloud platform it would also check what to link first. On the models the terms cover, the offer still goes only to eligible business customers.

> "If you are eligible, ZDR can cover your staff's use. It can't cover the requests you serve to your clients."

*Note:* For an end customer that serves Claude onward, internal use alone can get ZDR.

> "If you are not eligible, your requests keep standard retention."

*Note:* Such requests stay in a separate group from eligible traffic, such as another workspace.